**Async tools: answer from the tool-use event**

Async tools let a Claude Managed Agents (beta) agent continue its other work while one tool call waits for your confirmation. A call you allow can start even though an earlier call is still waiting. The `session.status_idle` event, which otherwise lists the calls waiting on you, might never come in such a session. Send your `user.tool_confirmation` when the call's tool-use event arrives, and use that event's ID to identify the call.